**Our team tracks vulnerabilities in a spreadsheet and goes through it once a week. Honestly, is that going to hold up?**

Anthropic thinks it is unlikely to. In "Preparing your security program for AI-accelerated offense," it warns that a process still built around a spreadsheet and a weekly meeting probably will not keep up. Anthropic advises planning for an order-of-magnitude increase in finding volume, and says intake, triage and remediation tracking all need to keep pace with the growing number of vulnerabilities being exposed. To cope with the sheer volume, it suggests considering some amount of automation, with humans in the loop.